An agent definition, as laid out by the Managed Agents builder in the Claude Console (beta on every model), has four groups of fields:

* Model and system prompt
* MCP servers
* Tools
* Skills

The visual interface walks the developer through each one. In the first group, the developer picks a model and writes the system prompt in a full-width editor.